**I assumed the newer Sonnet models couldn't be used with Zero Data Retention, given all the safety checks on requests. Is that right?**

That assumption is mistaken. Claude Sonnet 5.6 and Claude Sonnet 5.5 are both compatible with Zero Data Retention (ZDR).

The safety checks you mention are real: both models run automated classifiers on every request, and a narrow set of higher-risk requests either fall back to another Sonnet model or are blocked directly. Those safeguards and ZDR compatibility both hold for each model, so ZDR compatibility isn't a point of difference when you choose between Sonnet 5.6 and Sonnet 5.5.